In a lecture hall, an AV technician is building a Windows control panel with two jobs: silence the sound in a Zoom meeting and steer a camera at the far end of the call.

Both features sit under `IMeetingService` in the Zoom Windows Meeting SDK, according to the navigation guide in the partner-built Zoom plugin from Anthropic's knowledge-work-plugins repository. The SDK is a tree of singletons that developers traverse rather than construct, and the two paths differ in length. Muting audio takes one step, `IMeetingService` → `IMeetingAudioController`, with `GetMeetingAudioController()` as the getter. Controlling a remote camera takes two steps, `IMeetingService` → `IMeetingVideoController` → `IMeetingCameraHelper`, because the camera helper is a Level 3 child of the video controller. The technician first obtains the video controller with `GetMeetingVideoController()` and then moves down to `IMeetingCameraHelper`.